A consultant writes Rust software for several clients, and each one buys cloud services from a different provider. One runs on AWS, another on Google Cloud, a third on Microsoft's platform, and a fourth calls Anthropic directly. He would like to know whether a single library can reach Claude in all of these places.

The Rust SDK for the Claude API, released in public beta on December 16, 2026, works with the Claude API, Amazon Bedrock, Claude Platform on AWS, Claude Models on Google Cloud, and Microsoft Foundry. On Google Cloud it covers both the Anthropic managed and the Google managed offerings. For each client he installs the same crate from crates.io with `cargo add anthropic`. Since the SDK is still before version 1.0, minor releases may include breaking changes.